# Worked example: one query through `process_query` in a Rust MCP client

This walk-through follows a question through the example Rust chatbot client that links Claude to a Model Context Protocol (MCP) server using the rmcp crate.

**Step 1: the starting state.** `process_query` needs an active session. Without one, it fails with "Client is not connected to any server". With one, it opens the history with a single user message and makes the first Claude API call, tools included, through the client's `request_model` method.

```rust
let session = self
    .session
    .as_ref()
    .context("Client is not connected to any server")?;
let mut messages = vec![Message::user(vec![json!({"type": "text", "text": query})])];
let mut final_text = Vec::new();
let mut content = self.request_model(&messages).await?;
```

**Step 2: sorting the response.** Suppose the reply holds a thinking block, a `text` block and a `tool_use` block, which is a request to run a tool. The text is added to `final_text`, the `tool_use` block is queued for execution, and the sorting step ignores the thinking block like any other type.

**Step 3: reading the request.** The client pulls `name`, `id` and `input` from the block. Suppose the name is `get_alerts` and `input` is missing. The input then defaults to `{}`, and the output gains the line `[Calling tool get_alerts with args {}]`.

**Step 4: calling the server.** Arguments are attached only when the input is a JSON object.

```rust
let mut params = CallToolRequestParams::new(name.to_string());
if let Some(arguments) = input.as_object().cloned() {
    params = params.with_arguments(arguments);
}
let outcome = session.call_tool(params).await;
```

**Step 5: finishing.** If the next response contains no `tool_use` block, the method returns `final_text.join("\n")`. Otherwise the cycle repeats, for at most `MAX_TOOL_TURNS` iterations.